**Is Claude's newest answer in the cache yet?**

Not from the call that produced it. Consider the second request of a tool-use loop with thinking on the Claude API, where the cache breakpoint is on the tool result. Four items are saved: the original user message, the thinking block from the prior turn, the `tool_use` block and the tool result. The fresh thinking and text that Claude generates in reply are excluded. The rule behind this is that prompt caching applies to a request's content and not to its response.